**Q: I'm new to business development, and I was handed a prospect briefing made with the S&P Global plugin's tear-sheet skill. It lists customers, vendors, partners and competitors. What am I supposed to do with each list?**

Each of the four lists in the Sales/BD template has its own sales purpose. Customers are who the prospect sells to, which helps you understand its go-to-market and spot target customers you share. Vendors / Technology covers what the prospect buys, and it identifies displacement or integration opportunities. Partners are who the prospect works with, which suggests co-sell angles and mutual connections. Competitors are who it competes against, and they give you positioning context.